A week after scheduling a morning bug report, Carmen, a product-minded engineer at a travel app, rewrites part of the agent's instructions. She wonders whether the scheduled runs will pick up the change and whether she must sign in to the error tracker all over again.

For the Sentry triage quickstart on Claude Managed Agents, she edits the prose in `agents/sentry-triage.md`, which is the system prompt, and runs the setup script again:

```bash
./agents/setup.sh --org <org-slug> --project <project-slug>
```

Re-running `setup.sh` does three things. It reuses the existing Sentry credential in the vault. It publishes any file edits as a new agent version. It also re-pins the deployment, the resource that the cron schedule fires, to that new version, so the scheduled runs use Carmen's edit.